A solar installer's quoting agent uses an MCP server to post updates to an outside messaging service. The developer locked the agent's pods down to no internet, then was surprised to see messages still arriving.

This is how self-hosted Claude Managed Agents works. `egress.mode` in `cma-values.yaml` limits only the sandbox's own traffic, the traffic of the pod that runs the agent's shell and file tools. The Managed Agents server makes the model calls and connects to MCP servers, so both work in every mode: `closed`, `gateway` and `publicInternet`.

For the installer, this means the messaging integration needs no looser mode, even though a `curl` to a website fails inside a `closed` sandbox. It also means that `closed` doesn't stop all outbound data. An agent can still send data through model calls and MCP servers, including this messaging one, whichever mode is set.